On a whiteboard at a fantasy-sports analytics company, someone has drawn a cheap Claude model answering roster questions with a stronger one standing by for hard cases. Nobody can say whether the second model would earn its complexity, because there is nothing to compare it against.

What the team lacks is a baseline, and an effort sweep on one model provides it. Effort is the Claude API parameter that governs how much a model thinks, calls tools and checks itself. The team takes a sample of its real traffic and runs it through a single model at two or three effort levels. Each level gets a separate session, because changing top-level effort mid-session invalidates the prompt cache and distorts the comparison.

Plotting score against cost gives a curve. Any multimodel strategy, whether an advisor or an orchestrator, has to beat that curve before it's worth building.